Guessing by pattern, a developer at an aquarium-supplies retailer wrote out a neat grid of model names for an autonomous care-sheet writer: three families, three 5-series versions each. She wants to try them all before settling on one.

The grid does not match what Claude Managed Agents, Anthropic's beta feature for autonomous agents, supports. Its 5-series Opus, Sonnet and Haiku list has seven entries:

| Family | Supported IDs |
| --- | --- |
| Opus | `claude-opus-5-6`, `claude-opus-5-5`, `claude-opus-5` |
| Sonnet | `claude-sonnet-5-6`, `claude-sonnet-5-5`, `claude-sonnet-5` |
| Haiku | `claude-haiku-5-5` |

Opus and Sonnet each have three IDs, while Haiku has just `claude-haiku-5-5` in this series. She trims her grid to these seven and passes each as `model` when creating an agent with `client.beta.agents.create` in the Python SDK.